**Kept turns in recent-turn and background compaction**

Kept turns are whichever turns sit after the compaction block in a Claude API conversation, where the block holds the summary of older messages. Their origin depends on the compaction pattern. In compaction that keeps recent turns, you choose them by leaving the latest exchanges out of the compaction request. In background compaction, timing produces them: they are the turns that arrived while the API was writing the summary. On models with preserved thinking, such as `claude-fable-5-1`, both kinds follow the same validity conditions. The feature is in beta under the `compact-2026-09-04` header.